**Q: In a twenty-turn chat, whose thinking am I paying input tokens for: the last reply's, or every reply's?**

It depends on the model. Claude Haiku 4.5 kept only the latest turn's thinking blocks in context. Claude Haiku 5.5 keeps the thinking blocks from all earlier assistant turns, and they count as input tokens. Expect multi-turn conversations on Claude Haiku 5.5 to carry more input tokens as a result. That increase comes on top of a separate change, the newer tokenizer that counts the same text as approximately 30 percent more tokens, so the tokenizer alone won't explain the growth you see. To remove older blocks from a long conversation, use thinking block clearing.